**Passing several values for one filter**

To filter a spend limit listing by more than one member, write the parameter again for every value and append `[]` to its name each time. The string `user_ids[]=user_01AbCdEfGh&user_ids[]=user_01JkLmNoPq` supplies two IDs, `user_01AbCdEfGh` and `user_01JkLmNoPq`, to the same filter. This repeated form is called bracket notation, and it is the serialization used for list parameters in the Claude Enterprise Admin API (public beta; requires an Enterprise plan and enabled usage credits).